spec-doctor is a skill in SpecSheriff, a Claude marketplace plugin for spec-anchored development. It checks a repository's setup for SpecSheriff, and it goes over the repository's instruction files for agents together with the user. One case for using spec-doctor is when the user suspects that the SpecSheriff tools no longer check the repository.